**Q: I take it the number of questions per round in /math-proof:siege goes up once the run escalates?**

Correct, with the default settings. In this skill from the math-proof plugin for Claude Code, a round's cap on queries (the questions sent to workers) is the WAVE setting before round ESC_ROUND and the WAVE_DEEP setting from ESC_ROUND on. The defaults are WAVE = 4, WAVE_DEEP = 10 and ESC_ROUND = 4. The same cap has to appear in two places: the plan brief given to the judge sub-agent and the `check` command of the `ledger.py` script. Passing WAVE to the check command in round ESC_ROUND or later would silently set part of that round's wave of queries aside.